**Three notes on the same topic, and one of them is wrong**

*So, funny thing: our Claude Fable 5 agent keeps lesson files between runs, and I opened the folder today. Near-duplicates, a lesson that later proved false, and stuff that's already in the repo. How do people handle this?*

Each of those problems has a matching rule in the recommended memory prompt for Claude Fable 5. Information that the repository or the chat history already holds stays out of the notes. When a lesson touches something an existing note covers, the agent edits that note instead of starting another. A note that proves incorrect gets removed. Add this to your memory instructions:

```text
Don't save what the repo or chat history already records; update an existing note rather than creating a duplicate; delete notes that turn out to be wrong.
```